When an application runs on Claude Opus 4.1, 4.5, 4.6, 4.7 or 4.8, the detailed documentation to read is the one for that exact version, as Anthropic publishes a separate document for each of the five. The links share the shape of https://www.anthropic.com/claude-opus-4-8-system-card, so Claude Opus 4.6 is found at https://www.anthropic.com/claude-opus-4-6-system-card. That document is titled the Claude Opus 4.6 System Card, and the other four are named the same way.